**Q: Which Docker flags keep a Claude Code or Agent SDK agent from escalating privileges? Isn't Docker's default seccomp profile already as strict as it gets?**

Docker's default profile blocks roughly 44 syscalls, and a custom profile can block more. Combine it with three other flags:

```bash
docker run \
  --cap-drop ALL \
  --security-opt no-new-privileges \
  --security-opt seccomp=/path/to/seccomp-profile.json \
  --user 1000:1000 \
  agent-image
```

`--cap-drop ALL` strips Linux capabilities, among them `NET_ADMIN` and `SYS_ADMIN`, that could be used to escalate. `--security-opt no-new-privileges` closes the route of gaining privileges through setuid binaries. The `seccomp` option narrows the set of syscalls available. `--user 1000:1000` makes the container run as a non-root user.